**Code review: a half-finished port to Claude Models on Google Cloud (Anthropic managed)**

The pull request moves a TypeScript service from Google's Vertex AI to the Anthropic-operated Claude API on Google Cloud. It contains this client, which is in beta, and this deployment environment:

```typescript
import { AnthropicGoogleCloud } from "@anthropic-ai/google-cloud-sdk";

const client = new AnthropicGoogleCloud();
```

```
ANTHROPIC_API_KEY=TODO-create-in-console
ANTHROPIC_GOOGLE_CLOUD_PROJECT=my-project
ANTHROPIC_GOOGLE_CLOUD_LOCATION=TODO-match-our-vertex-region
```

**Client import: approved.** Replacing the Vertex client is a required migration step, and this is the right class.

**`ANTHROPIC_API_KEY`: delete the line.** The TODO cannot be completed, since the Claude Console does not issue keys for this organization. The client would ignore the variable anyway, just as it ignores `ANTHROPIC_AUTH_TOKEN` and `ANTHROPIC_BASE_URL`.

**`ANTHROPIC_GOOGLE_CLOUD_LOCATION`: delete it or set `global`.** Nothing on this platform corresponds to a Vertex AI regional or multi-region endpoint. The default is `global` and it should stay so. Any data-location requirement belongs in a discussion before merge. US-only inference is a request setting, `inference_geo: "us"`, sent every time, and it multiplies the price by 1.1, matching the Claude API.

**Missing: workspace ID.** Add `ANTHROPIC_GOOGLE_CLOUD_WORKSPACE_ID` with a value beginning `wrkspc_`. With neither it nor a base URL set through `ANTHROPIC_GOOGLE_CLOUD_BASE_URL`, the client raises an error.

**Before merging.** Confirm that first-time setup is finished and that the service's identity was granted `roles/claude.user`. Search the code for older model IDs that have an `@` before the date and turn it into a hyphen.